**Keeping advanced Skill material out of context until it is needed**

A PDF Agent Skill can offer a form-filling guide, a method reference and usage examples without placing their text in `SKILL.md`, its main instruction file. That file keeps only YAML frontmatter (`name` and `description`), a brief quick start and a set of links:

```markdown
## Advanced features

**Form filling**: See [FORMS.md](FORMS.md) for complete guide
**API reference**: See [REFERENCE.md](REFERENCE.md) for all methods
**Examples**: See [EXAMPLES.md](EXAMPLES.md) for common patterns
```

Each linked file enters Claude's context only when the task requires it. Among the progressive disclosure patterns, which load content in stages, this layout is called "high-level guide with references."